**A rule at the door, or a record afterward?**

An electric scooter startup marks prototype schematics with a Microsoft classification. The product lead asks for two things: keep those files out of Claude Enterprise chats, and produce a monthly list of how accepted uploads were marked. The developer hoped that one polling script could do both.

These are jobs for two features. Label checks in Inference hooks allow or deny uploads based on a Microsoft Purview sensitivity label, so they fit the first request.

The Compliance API fits the second. It returns the labels that a file had at upload, in the `purview_sensitivity_labels` field of Get file metadata, the `files` entries of Get chat messages, and upload activities in the Activity Feed. That reporting is in beta for Claude Enterprise organizations, and some, such as those with zero data retention, don't get it.